On rare occasions, the Claude API might send back a response whose contents differ from the type that the Anthropic C# SDK expects. By default, the method call still completes without an exception. The mismatch surfaces later, at the moment the code directly accesses the affected property, and the type thrown at that point is `AnthropicInvalidDataException`.